**Inspecting and editing an environment's work items**

Changing the metadata of a work item in a Claude API beta environment follows merge semantics, and the call is a POST to `/v1/environments/{environment_id}/work/{work_id}` (Update Work Item). For detailed information about one item, a GET goes to that identical path (Get Work Item). Seeing which work items an environment holds needs no work ID: `GET /v1/environments/{environment_id}/work` (List Work Items).